**Where Claude Enterprise default spend limits are configured**

An admin who wants a default spend limit for a seat tier, a group, or the whole Claude Enterprise organization makes that change in claude.ai. Those three kinds of defaults are not what the Claude API's spend limit write handles for Enterprise. When the goal is instead a cap on one individual member, the admin can call Set Spend Limit, the beta method at `POST /v1/organizations/spend_limits`, with a `user` scope, the one scope type it accepts from Claude Enterprise.